`github.com/anthropics/anthropic-sdk-go/v2` is the import path of the Anthropic Go SDK, the Go library for the Claude API (Go 1.25+). Although the path ends in `v2`, code refers to the package as `anthropic`. A subpackage, `option`, holds client options such as `option.WithAPIKey`. Installation uses `go get`:

```bash
go get github.com/anthropics/anthropic-sdk-go/v2
```

```go
import (
	"github.com/anthropics/anthropic-sdk-go/v2" // imported as anthropic
	"github.com/anthropics/anthropic-sdk-go/v2/option"
)
```